The Flint plugin, which builds and manages websites with Flint's AI website builder and appears in the Claude plugin marketplace, gives users three ways to manage their work. They can view sites across multiple connected organizations. They can queue up several changes at once. They can also deploy to production when they are ready, so the timing of a production deployment is the user's choice.